An online furniture shop discovers that the second revision of its delivery-questions assistant quoted an old phone number. The assistant has since moved on to a fifth revision, and the developer goes looking for a way to open the second one and correct the number in place.

Claude Managed Agents has no such operation. An agent, the stored object that defines a model, system prompt and tools, keeps an append-only version history. Each version is immutable, so a past version cannot be edited.

Corrections go forward. The developer sends the right text as an update, and because it changes the agent, it becomes version 6:

```
POST /v1/agents/{id}

{"system": "You answer delivery questions. Give customers the current support number."}
```

Version 2 keeps its original wording, which means that anything pinned to version 2 refers to the same configuration it always did.